Someone on the support desk asks Rafael, the help-desk lead, exactly when an idle Claude conversation will disappear. The last message went out at 3PM UTC on March 1, and the company keeps chats for 30 days. Rafael guesses 3PM on the final day.

The hour is different. With custom data retention on a Claude Enterprise plan, deletion happens at midnight UTC on the scheduled day, whatever time the last message was sent. For this conversation, a 30-day period counted from the March 1 message leads to deletion at midnight UTC on March 31. Staff in other time zones should convert from UTC to find their local time. After that moment the chat and its artifacts are permanently deleted and cannot be recovered.